Three mistakes in a destination's settings can keep Claude API spans from reaching your OTLP endpoint, and each has its own likely error. An incorrect authentication header tends to appear as "HTTP error (status 401)" or "HTTP error (status 403)". A bad path in the **OTLP endpoint URL** or **Traces endpoint URL** tends to appear as "HTTP error (status 404)". A URL that forwards elsewhere fails because the API won't follow it; switch to the target URL when you see "Redirect (status 3xx)".